**Other files covered by `permissions.blockWritesOutsideWorkingDirectories`**

With `permissions.blockWritesOutsideWorkingDirectories` on, Claude Code blocks Claude's writes to settings files, and it counts more files as settings files than your own. A file that you passed to `--agents` or `--mcp-config` is one, and you edit it yourself. The stored copy of server-managed settings is another, along with the files kept with it. For those, ask an Owner to change the setting in server-managed settings.